**I'm an admin and assumed I could revoke a member's plugin share through the API. Also, does a listed share mean the recipient definitely has access?**

Neither assumption holds. In the Claude Enterprise Plugins API, shares are read-only: you can list them with `GET /v1/organizations/plugins/{plugin_id}/shares`, but you can't create, change or remove them there. A share records who a member has shared their own plugin with, so shares exist only on member-owned plugins. Organization-owned plugins use installation settings instead.

Appearing in the list doesn't prove access either. A listed share gives access only while that kind of sharing is turned on for your organization in claude.ai.